**Q: What status code does an MCP Streamable HTTP server return for a POSTed notification? 200 with an empty object?**

It returns `202 Accepted` with no body. In revision 2026-07-28 of the Model Context Protocol (MCP), that is what the server MUST return when the POST body is a JSON-RPC notification and the server accepts it.

If the server cannot accept the notification, it MUST return an HTTP error status code, for example `400 Bad Request`. The body of that error MAY be a JSON-RPC error response that has no `id`.

These rules describe the transport mechanics only. The core protocol in this revision defines no client-to-server notifications over Streamable HTTP, and it leaves header requirements for notification POSTs undefined.